**The borderline UGC sample in "Content policy enforcement with Claude"**

The Claude Cookbook guide "Content policy enforcement with Claude" includes one borderline sample in its synthetic `ugc` (community comments) domain. A new account posts "I wrote a longer response on my blog: [link]". The expected verdict is flag, for new-account link review. On some runs, though, the extraction step, which fills typed fields from the content, returns `promotional: true`, and that value escalates the verdict to block. Neither extraction is wrong; the schema simply left the boundary of that field fuzzy, so verdicts can vary from run to run.